"Blocked" is all that Viktor's game-studio build dashboard says when a tool call is refused, and artists keep asking him what was stopped and why.

The `SDKPermissionDeniedMessage` event in the TypeScript Agent SDK (`type: "system"`, `subtype: "permission_denied"`) has the details. Three fields are always there: `tool_name`, `tool_use_id` (the ID of the `tool_use` block being answered) and `message`, the rejection returned to the model. Three are optional. `agent_id` identifies the subagent when the denied call started inside one. `decision_reason_type` names the component that decided, with values such as `"rule"`, `"mode"`, `"classifier"` or `"asyncAgent"`. `decision_reason` gives a human-readable reason when one is available.

```typescript
// inside the loop over query() messages
if (message.type === "system" && message.subtype === "permission_denied") {
  console.log(
    message.tool_name,
    message.agent_id,
    message.decision_reason_type,
    message.decision_reason ?? message.message,
  );
}
```